An organization on sales-assisted Claude Enterprise normally pays each emailed invoice through a payment link, with nothing charged to a saved card. To have upcoming invoices billed to a card without that step, the organization contacts its Anthropic account manager and asks for automatic payment. The money then leaves earlier, on the date of the invoice rather than when the payment term ends. Looking in Organization settings > Billing won't help, because its payment method controls serve self-serve Enterprise plans only.